**`room_phone_number` and `room_calling_plan` scopes**

`room_phone_number` and `room_calling_plan` are resource names in Zoom Phone's granular OAuth scopes for Zoom Rooms. In the granular scopes reference of the partner-built Zoom plugin for Claude, `phone:write:room_phone_number` assigns phone numbers to a room and `phone:delete:room_phone_number` removes one. Likewise, `phone:write:room_calling_plan` assigns calling plans and `phone:delete:room_calling_plan` removes a plan. All four are listed only with an `:admin` or `:master` suffix.